A small driver that lets Claude load a page, capture it and click on it needs three action members plus a state report. The members are `navigate`, `screenshot` and `left_click`. The report, which no driver can omit, is `_browser_state` in Python and `browserState` in TypeScript. Anthropic's advanced example for the beta browser toolset combines these in a class named `MyBrowser`. Its URL policy is merely a sample, and the `backend` object it relies on stands for code you write around a library such as Playwright.